Priya manages operations at a logistics firm and is tired of confirming every Slack lookup Claude makes. She wants to skip the prompt for that tool and wonders what her administrator has to change.

Her company is on a Claude Enterprise plan and her role is set to "Custom," so two settings decide the matter. One is the organization-wide tool policy under Organization settings > Connectors. The other is the highest grant among the custom roles her groups give her. Claude takes the stricter of these two as her effective ceiling, the limit on her personal approval menu.

The ceiling reaches "Always allow" only when the policy and the role grant are both "Always allow." Priya's menu then offers Always allow, Needs approval and Blocked, plus Always ask if that option is available, and she can pick Always allow to stop the per-call confirmation.